`audience`, a field in the `match` block of an Anthropic federation rule, restricts which Google identity tokens can be exchanged for Claude API access under Workload Identity Federation. Set it to the exact value the Google Cloud workload requests from the metadata server, and the rule rejects tokens issued for other consumers. A workload that sends the request below pairs with `"audience": "https://api.anthropic.com"` in the rule:

```text
GET http://metadata.google.internal/computeMetadata/v1/instance/service-accounts/default/identity?audience=https://api.anthropic.com&format=full
Metadata-Flavor: Google
```